**The latency workflow and its neighbours in the claude-api skill**

Latency in a Claude application is judged per completed task, on the wait that the application's users actually feel. The claude-api skill has a workflow dedicated to shortening that wait, started with `/claude-api latency-optimize`. Anything typed after the subcommand, such as a path, a target or a change to try, is treated as the request. Reducing spend is a separate goal, and it belongs to a sibling workflow named `cost-optimize`.

Latency work sometimes turns out to need a different kind of work, so `latency-optimize` is able to hand over to four related workflows:

- `build-eval`
- `prompt-audit`
- `hillclimb`
- `preserved-thinking-migration`

A handover does not carry blanket permission with it. When a user agrees to start a sibling workflow, that agreement only starts it. The sibling's sign-offs and its billed runs each still need their own yes.

Measurement is central to the workflow, and it does not always require launching the application. The skill ships a script called the probe, found at `shared/latency-optimization/latency_probe.py`. The probe times one request shape without running the app.

A timing alone does not settle whether a change is good. The workflow calls a change a win only after two things are shown on the workload in question: a measurement shows that the wait fell, and the project's eval (its test of answer quality) shows that quality held. Where a project has no eval, changes stay proposals and their timings are labeled "quality not checked". The current setup and the change are also timed within one run, on the same tasks and from the same client, because latency varies with traffic load and time of day.